**`DeleteObject` in the Zoom plugin's WPF bitmap conversion**

`DeleteObject` is a function imported from `gdi32.dll` in the WPF bitmap conversion recommended by the Zoom plugin's Video SDK Windows guide. Its job there is to release the handle obtained from `bitmap.GetHbitmap()`, which prevents a GDI handle leak. The call sits in a `finally` block of the conversion method.

```csharp
[DllImport("gdi32.dll")]
private static extern bool DeleteObject(IntPtr hObject);
```

```csharp
finally
{
    DeleteObject(hBitmap);  // Prevent GDI handle leak
}
```